**I've been asked to write a one-page versioning policy for the Agent Skills we run on the Claude API. What has to be on it?**

Cover four parts:

1. **Production:** pin each Skill to a specific version. Requests that omit `version` run the latest one, so any workspace member's upload would immediately change production agents. Each update needs a full security review and a run of the full evaluation suite before promotion.
2. **Development and testing:** use latest versions to validate changes ahead of promotion.
3. **Rollback plan:** keep the previous version, and revert to the last known-good version immediately if a new one fails evaluations in production.
4. **Integrity verification:** compute checksums of reviewed Skills, verify them at deployment time, and use signed commits in the Skill repository.